**Slipped a zero-token item into a bulk job and it errored. Bug on my side?**

*Pretty new here. I put one `max_tokens: 0` entry at the top of a Message Batches submission, hoping it would load my prompt into Claude's cache before the rest ran.*

Your payload is probably fine; the placement isn't allowed. The Claude API treats `max_tokens: 0` inside a Message Batches request as an `invalid_request_error`, so a batch can't carry a prompt cache pre-warm (a request that writes the cache and generates nothing). A pre-warm has to be an ordinary, non-streaming request made outside any batch.

Consider whether you need one at all. Pre-warming pays a cache-write charge now to lower time to first token on the next real request, which is worthwhile for chat, voice or other interactive use and not for background jobs.